**WinForms and WPF Zoom Video SDK samples compared**

Two C# samples, ZoomVideoSDK.WinForms and ZoomVideoSDK.WPF, are assessed in the Windows Video SDK integration guide of the Zoom plugin, part of Anthropic's knowledge-work-plugins repository. Both reach the native SDK through a C++/CLI wrapper. The table sets the guide's approvals side by side.

| Concern | WinForms | WPF |
|---|---|---|
| Reaching the UI thread | `InvokeRequired` plus `BeginInvoke` | Dispatcher `CheckAccess()` plus `BeginInvoke` |
| Frame rate | 30fps limit that prevents UI overload | 30fps limit |
| Image handling | `.Image?.Dispose()` before assignment | `BitmapImage.Freeze()` for cross-thread safety, `BitmapCacheOption.OnLoad` for stream handling |
| Shutdown | `LeaveSession` and `Cleanup` in `OnFormClosing` | `LeaveSession` and `Cleanup` in `OnClosed` |

WinForms earns two further credits: its JWT token decoder handles URL-safe Base64 properly, and all of its operations sit inside try/catch.

*Shared faults.* In each sample, `ZoomSDKInterop.cs` lacks the `IDisposable` pattern, which the guide rates medium in both. Each also carries its own YUV conversion code, which the guide says to remove because the wrapper already does that work. The rating differs here: info for WinForms, low for WPF.

*WinForms only.* A low-severity note asks for a `_sdkManager != null` check before events, once `Cleanup` has run.

*WPF only.* Converting bitmaps through a MemoryStream as PNG is a medium issue, and the guide recommends `Imaging.CreateBitmapSourceFromHBitmap` for speed. At info level, it observes that the `WriteableBitmap` error bitmap has no text drawn on it and suggests considering `DrawingContext`.